The worker-classification skill in Anthropic's employment-legal plugin asks, in its intake group "The arrangement", how the company wants to structure a proposed engagement: direct contractor, staffing agency temp, or vendor/SOW (a company-to-company statement of work). If a staffing agency is involved, Claude is to ask who pays the worker, the agency or the company, and who controls day-to-day work. The group also covers whether there will be a written contract, roughly how long the engagement will last, and whether the worker will work alongside employees doing similar work.